Wei, a data analyst at a game studio, added up a month of daily Claude usage rows and compared them with a single month-long request. Most totals agreed, but some counts of unique things did not, and she suspected a bug.

She was using rollup mode, which `starting_date` enables on the Claude API's List User Activity endpoint (`GET /v1/organizations/analytics/users`, beta, Claude Enterprise plan, `read:analytics` key). In that mode addable counters are summed across days. A distinct count, however, is never summed where adding days could count the same item twice. Its range value is instead one of four things: recomputed exactly over the window, approximated with typical error under 2%, null, or, for creation-event counts whose daily values cannot overlap, a per-day sum that is itself exact. Each field's description says which applies, so Wei should check it before comparing against her own sums.